**Our how-to articles are mostly numbered procedures. If I hand them to Claude as XML, does every step need a tag of its own?**

No. In the pattern Anthropic uses for passing a knowledge base to Claude, the numbered steps stay as plain text inside a single `<content>` tag. Each article gets one `<entry>` with an `<id>`, a `<title>` and its `<content>`, and an outer `<kb>` tag holds all of the entries:

```text
<kb>
  <entry>
    <id>1</id>
    <title>Reset Active Directory password</title>
    <content>1. Go to password.ourcompany.com
2. Enter your username
3. Click "Forgot Password"
4. Follow email instructions</content>
  </entry>
</kb>
```

To add a second article, such as "Connect to VPN", write another `<entry>` with `<id>2</id>` inside the same `<kb>` block.